The `usage` object in a sample on-demand compaction response from `claude-opus-5-6` splits its numbers across two levels. On-demand compaction is the Claude API beta (header `compact-2026-09-04`) that summarizes a conversation on request. Both top-level counts are zero, and the tokens of the summarization appear under `iterations`:

```json
"usage": {
  "input_tokens": 0,
  "output_tokens": 0,
  "iterations": [{ "type": "compaction", "input_tokens": 144, "output_tokens": 276 }]
}
```